A business school student is writing about what companies do after a first success with AI in one team. She needs an example of stated next steps, ideally with a quotation from someone inside the company.

Anthropic's Claude Enterprise case study on Sourcegraph, a code intelligence company, closes with such plans. At the time, Sourcegraph planned to integrate Claude for Work further across its teams and into its workflows. It sought to explore new AI capabilities, strengthen its partnership with Anthropic, and continue focusing on open-source sustainability and community engagement. Justin Dorfman, Sourcegraph's Open Source Community Manager, said, "we look forward to pushing the limits of Claude 3.5 Sonnet to deliver high-value action items for our product team. This will improve the chat-oriented programming experience for Sourcegraph customers." She should cite these as intentions, since the study presents them as plans.